An IT specialist is asked to list the outside services that a marketing team's new Cowork plugin connects to, with their addresses. The plugin is Tribe AI's Brand Voice, which reaches those services through seven MCP connectors, each a connection to an MCP server at a given URL:

- Notion: `https://mcp.notion.com/mcp`
- Atlassian: `https://mcp.atlassian.com/v1/mcp`
- Box: `https://mcp.box.com`
- Microsoft 365: `https://microsoft365.mcp.claude.com/mcp`
- Figma: `https://mcp.figma.com/mcp`
- Gong: `https://mcp.gong.io/mcp`
- Granola: `https://mcp.granola.ai/mcp`

In the plugin's folder, `partner-built/brand-voice` in the anthropics/knowledge-work-plugins repository on GitHub, the file `.mcp.json` holds the 7 MCP server connections. Google Drive and Slack are absent from this list because the plugin uses them as native Claude integrations.